After an `identity: aws_credentials` entry is added to or changed in the secrets file of the self-hosted Agent Proxy for Claude Code, the proxy needs a restart, and a matching credential has to be saved. Someone with permission to manage the whole organization adds a new custom connector to a Claude Tag bundle, while an Agent Proxy key exists that is neither revoked nor expired. **Allowed websites** gets the entry's hosts. Before clicking **Connect**, open the **Credential type** list, find the **Self-hosted agent proxy** group, and select **AWS attached IAM role**.